Halfway through a long ski resort operations manual, the request dies on the developer's side: a shared HTTP wrapper gives up on any call after a fixed total duration. No response comes back, so there is nothing to continue from.

Resumable Messages, a Claude API beta enabled with the `resumption-2026-10-08` header and `"resumption": {"type": "enabled"}`, suit turns that need more time than one request allows. When a response stops at the server timeout, the API can pause the turn and return a resumption token. The client has to be waiting to receive it. If the client limits the time of a whole request, set that limit equal to the server timeout or higher. This applies to the SDK's automatic resuming as well as to hand-written loops. Where a request can't run for 60 minutes, shorten the server timeout so that the turn pauses sooner.